`memory_store.archived` and `memory_store.created` are two of the Claude Managed Agents webhook types for memory stores. The first fires when a store is archived, and re-archiving a store that is already archived emits nothing. The second fires when a store is created, which can happen in two ways: you create it, or an Anthropic-operated process clones one of your stores. There is deliberately no `memory_store.updated` type to go with them.